`issuer` and `token_endpoint` in authorization server metadata each have a condition under Enterprise Managed Auth, the Claude Team and Enterprise feature that connects users to an MCP connector without OAuth consent. The `issuer` value must match the URL that Claude fetched the metadata from, following RFC 8414 section 3.3. The `token_endpoint` must be on the same registrable domain as `issuer`. For example, `https://api.example.com/token` is acceptable for the issuer `https://www.example.com`.